A network engineer at a publishing house, Wen, is drawing a map of the traffic that Cowork produces on staff laptops. She has the shell commands placed inside the virtual machine (VM) and needs to know where everything else goes.

Claude Desktop handles connector requests outside the VM. It usually sends them through Anthropic's servers, which then contact the service. If an organization deploys Claude Desktop with its own model provider, the path is different: Claude Desktop contacts each connector's service directly from the user's computer.

Desktop extensions and local Model Context Protocol (MCP) servers take a third route. They run on the user's computer, outside the VM, and use that computer's network connection. Wen adds a footnote for plugins: the MCP servers a plugin adds are usually outside the VM as well, but in some setups Claude might start them in it or contact them from it.